Questions about how to chunk text, what text embeddings are, or how BM25 lexical search fits with retrieval map to a set of Claude Academy lessons on Retrieval Augmented Generation (RAG). Those lessons also lay out the full RAG flow, implement it, and finish with a multi-index RAG pipeline. They form the "RAG and Agentic Search" section of the course "Building with the Claude API".